**Decision guide: which sharing constraint applies to your EFS bucket's project?**

Customer-owned storage in Enterprise Frontier Safeguards (EFS, a Claude Platform beta) keeps Sealed Safety Data in a bucket that you own. On Google Cloud, a Terraform setup file grants Anthropic's service accounts access to that bucket. Domain-restricted sharing blocks such grants, because it limits IAM grants to your organization's members. It is the default for organizations created on May 3, 2024 or later. With it on and the accounts not allowed, the apply ends in an error such as "One or more users named in the policy do not belong to a permitted customer."

Find the constraints that apply to the project, and change each one.

**If `constraints/iam.managed.allowedPolicyMembers` applies:** it holds single accounts. Add every required account, meaning Anthropic's seven and your project's Cloud Storage service agent, and write `serviceAccount:` ahead of each address.

**If `constraints/iam.allowedPolicyMemberDomains` applies:** it can name only whole organizations, which leaves two choices.

| Option | What you do | Later applies |
| --- | --- | --- |
| Switch to the account list | On this project, enforce `constraints/iam.managed.allowedPolicyMembers` with your own organization and the required accounts, then override `constraints/iam.allowedPolicyMemberDomains`. | The accounts are listed in the policy. |
| Force account access | Take the constraint off this project, apply, and put the constraint back. | Repeat the procedure at any apply that adds or replaces a grant. |

The second option carries a recurring task, so plan for it whenever grants change. With either option, allow up to 15 minutes for a policy edit to take effect.